HTTP Basic is the credential type of the Gong connector in Claude Tag. It takes two values from Gong: the access key and the access key secret. Both are required, so an admin setting up the connector should obtain the complete pair from a Gong technical admin before opening the connect form under Claude's connectors.